The Zoom Team Chat API, which sends messages as an authenticated user, cannot send buttons. The API Selection Guide in the team-chat skill of the partner-built Zoom plugin (anthropics/knowledge-work-plugins) lists "Team Chat API can send buttons" as a misconception and states that only the Chatbot API, which sends messages as a bot, supports interactive components. The components it names are buttons, forms and dropdowns.